Mei manages an online tea shop's catalog. She passes her audience and selling points into her Python script, yet a printout of the outgoing prompts shows no trace of them.

Her script follows the Claude Cookbook's orchestrator-workers recipe, where an orchestrator LLM plans subtasks and worker LLMs write them. `FlexibleOrchestrator.process(task, context)` unpacks the dictionary with `**context`, so each key becomes an available template variable for both prompts. A variable reaches the model only where a matching placeholder exists, and the example's `ORCHESTRATOR_PROMPT` and `WORKER_PROMPT` contain neither `{target_audience}` nor `{key_features}`.

The fix is to add lines such as these to each template that needs the values:

```
Audience: {target_audience}
Key features: {key_features}
```

Placeholder names must match the `context` keys exactly. Once the placeholders are in a template, every call to `process()` has to supply those keys, because `_format_prompt` raises `ValueError` with "Missing required prompt variable" when one is absent.